An engineering manager is preparing a short talk for developers who write agents for Claude Code plugins. She needs a compact statement of what makes good agent instructions and how to treat ready-made templates.

Plugin-dev's system prompt design guide closes with five qualities of an effective system prompt. It is specific, clear about what and how. It is structured, organized with clear sections. It is complete, covering normal and edge cases. It is actionable, providing concrete steps. It is testable, defining measurable standards.

The guide also says how to use its four patterns, for analysis, generation, validation and orchestration agents: take them as templates, customize them for the domain, and iterate based on agent performance. Her slide lists the five qualities and tells developers to adapt a pattern to their field and revise it based on how the agent performs.